**Where do I get the `{workspace_id}` for the rate limits URL?**

Two places have it. For scripts, call the List Workspaces endpoint to retrieve your organization's workspace IDs. For a manual lookup, open the Workspaces page in the Claude Console at `platform.claude.com/settings/workspaces`. The IDs look like `wrkspc_01JwQvzr7rXLA5AGx3HKfFUJ`, and you substitute one into `/v1/organizations/workspaces/{workspace_id}/rate_limits`, the workspace endpoint of the Rate Limits API, which requires Admin API credentials.

If you use List Workspaces, be aware that it leaves out the default workspace unless you pass `include_default=true`. Add that parameter whenever the default workspace's ID is among the ones you need.